**Single-tenant Entra apps, GCC High and DoD in Claude Desktop**

How an administrator identifies a Microsoft Entra tenant on a Claude Desktop managed MCP server depends on the kind of tenant. A GCC High or DoD tenant is identified by its issuer, `["https://login.microsoftonline.us/<tenant-id>/v2.0"]`, entered in **Authorization server**, with the tenant field left blank. For a single-tenant Entra app in any other tenant, copy the Directory (tenant) ID into **Tenant ID** and also supply a **Scope**, which that field requires. All of these fields appear when **OAuth** is set to **Bring your own client**.